**Regression toward the mean in a hand-picked train slice**

Regression toward the mean is the tendency of unusually low scores to move back toward average when measured again. It undermines eval hill-climbing on a Claude-powered app when the train slice, the cases whose transcripts the analyzer reads, was chosen for low baseline scores. Those cases drift upward on re-run whether or not a change helped. The analyzer also sees only pathological cases and tunes for the tail. The visible symptom is a healthy train gain next to a flat test score.